**Delegating the tool loop to the Claude Agent SDK**

An agent that hunts for bugs in source code alternates between exploring files, reading them and reasoning about what it read. On the raw Messages API, the developer writes that cycle by hand as a `while stop_reason == "tool_use"` loop and also supplies custom file tools. The Claude Agent SDK removes both jobs: after one call to `query()`, Claude Code runs the explore-read-reason loop on its own with built-in tools.

The vulnerability detection agent in the Claude Cookbook, published April 22, 2026, shows the pattern in Python. Its find step, which searches C source for memory-safety bugs, is configured and started this way:

```python
MODEL_NAME = "claude-opus-4-7"

find_options = ClaudeAgentOptions(
    model=MODEL_NAME,
    cwd=str(TARGET_DIR),
    system_prompt={"type": "preset", "preset": "claude_code", "append": ENGAGEMENT_CONTEXT},
    allowed_tools=["Read", "Grep", "Glob"],
    disallowed_tools=["Bash"],
)
findings_text = await collect(query(prompt=FIND_PROMPT, options=find_options))
```

`TARGET_DIR` is the path of the code under review, `FIND_PROMPT` holds the task instructions, and `collect` is a helper from the notebook, not an SDK import.

Two options work together to orient the agent. The `cwd` option points it at the directory to work in, here the source tree being analyzed. The `system_prompt` value selects the `claude_code` preset, which keeps Claude Code's default system prompt, and `append` adds custom text to it. Because the default prompt already states the working directory, the agent never has to guess where it is.

The appended text, `ENGAGEMENT_CONTEXT`, records the ground rules of the assessment: authorized by the code owner, run in an isolated read-only sandbox, with findings headed for responsible disclosure. Those three claims must stay true for any real target.